**Why does my answer come back in pieces, some without citations?**

*I sent `search_result` blocks with citations enabled through the Messages API and got three text blocks back. The middle one has no citations at all. Is that a bug?*

That shape is normal. With search result citations on a supported model such as `claude-opus-5-6`, the response's `content` can be divided into several `text` blocks. A block that draws on one of your search results carries a `citations` array. A block that only links one cited passage to the next can arrive without one, like this:

```json
{
  "type": "text",
  "text": "\n\nTo set this up from scratch, you'll need to "
}
```

Read all the text blocks in order to get the whole answer, and write your rendering code so that it handles blocks with no citations.